**Marking a tab as new after a browser call (Claude Messages API)**

The `tabs` array in a Claude Messages API `browser_state` block lists every open tab after a browser toolset call, as a full inventory rather than a delta. To mark which of those tabs the call created, add a `state_changes` entry holding just that tab's `tab_id`, while the page title and URL stay on the matching `tabs` entry. The identifier has to be present in both places. Only tabs that survive to the end of the call qualify, since this is not a log of events. The entry's type is `tab_opened`.

```json
{"type": "tab_opened", "tab_id": "checkout"}
```